Harvey, the legal AI company, planned to expand Claude's role in areas where deep reasoning matters most, according to Anthropic's case study. The company was particularly excited about the growing interplay between models and agents, especially as it shows up in products like Workflows, where a Harvey agent guides users through complex legal tasks. These were stated as plans at the time of the case study.